**Q: I have the user ID of someone in our Anthropic organization. How do I pull their record in Go, and what do I call if I need to change it?**

With the Anthropic Go SDK, use `client.Organization.Users`. Its `Get` method takes a context and the user ID, and sends GET /v1/organizations/users/{user_id}. Its `Update` method takes the same two arguments plus an `anthropic.OrganizationUserUpdateParams` body, and sends POST /v1/organizations/users/{user_id}.

```go
// client is your SDK client; ctx is a context.Context.
user, err := client.Organization.Users.Get(ctx, userID)
if err != nil {
	return err
}

var body anthropic.OrganizationUserUpdateParams // fill in before calling
user, err = client.Organization.Users.Update(ctx, userID, body)
```

Reusing the `user` variable works because both methods return `*anthropic.OrganizationUser`.